**Q: Our recorder still puts @Claude in every transcript post, but Claude Tag has stopped writing notes. Surely a tag is a tag?**

A tag from the recorder is treated differently from a tag by a person. Check the channel's Respond automatically setting. When it is off, Claude Tag replies only when a person tags it, and it ignores the recorder's posts even though they contain @Claude. That continues until someone in the channel switches Respond automatically back on.

Turning the setting off is how a team quiets Claude across the whole channel. If you want notes for each call transcript without a human tag, turn it on again.